**Outline borrows the text color, ring borrows the fill**

A focused Claude button introduces no new colors. On the light variant, the 2-pixel outline is `#141413`, the text color, and the 2-pixel ring is `#FFFFFF`, the fill. On the dark variant they become `#FAF9F5` and `#141413`. The outline is set 2 pixels out from the button, and the ring is drawn by this line:

```css
box-shadow: 0 0 0 2px var(--claude-button-fill);
```

In the CSS for Claude Platform OAuth (beta) buttons, the rule responsible is `.claude-button:focus-visible`.